**Quoted money values in a spend limit increase request**

The values `"50000"` and `"12050.5"` carry quotation marks in the Claude API's example response for a retrieved spend limit increase request, so a JSON parser reads them as strings. One has no decimal part and the other has one, and both sit beside the currency code `"USD"`. Within the `spend_summary` object of the Get Spend Limit Increase Request example, `"50000"` is the `amount`, `"12050.5"` is the `period_to_date_spend`, and `"USD"` is the `currency`.